**Q: Each of our teams has its own workspace, and finance wants to see who spent what on Claude, and on which items. Is there a way to split the totals?**

Yes. The `cost_report` endpoint of the Usage & Cost Admin API, which requires an Admin API key, accepts a `group_by[]` parameter. Pass both `workspace_id` and `description` to break costs down by workspace and by cost description. The parameter name includes the square brackets. In Python, with `start_time` and `end_time` as `datetime` values, the request parameters look like this:

```python
params = {
    "starting_at": start_time.strftime("%Y-%m-%dT%H:%M:%SZ"),
    "ending_at": end_time.strftime("%Y-%m-%dT%H:%M:%SZ"),
    "group_by[]": ["workspace_id", "description"],
}
```

Before handing the figures over, note that `workspace_id` is null for the default workspace and that Priority Tier costs are absent from the cost endpoints.